Who operates Claude is what separates the two Claude services on Google Cloud. When Google runs the Claude models as part of Google Cloud's Agent Platform, the service is called Google managed. When Anthropic runs the Claude API and you reach it through your Google Cloud project, the service is called Anthropic managed. Their setups differ, and instructions written for one are not the instructions for the other.